**Design note: the local browser viewer for Managed Agents sessions**

Adding `--web` to `ant beta:sessions connect` replaces the `ant` CLI's terminal view with the Console's session viewer for a Claude Managed Agents (beta) session.

```sh
ant beta:sessions connect sesn_011CZkZAtmR3yMPDzynEDxu7 --web
ant beta:sessions connect sesn_011CZkZAtmR3yMPDzynEDxu7 --web --no-browser
```

**Serving.** The CLI starts a local server on `127.0.0.1` and serves the viewer from there. It prints the URL and launches the browser, and the second form above omits the launch. The server stays up until you press Ctrl+C.

**Credentials.** The page has a single counterpart, the `ant` process on your machine. That process makes the API calls on the page's behalf, which means that credentials remain inside the CLI and are never handed to the browser page.

**URL lifetime.** Each printed URL works one time, within two minutes. A reload of the same tab is fine, but opening the viewer somewhere else takes a new run of the command.

**Thread coverage.** For a multiagent session, the browser viewer follows every thread. The terminal view is narrower: it tracks only the primary thread, including coordinator-subagent messages.

**Terminal requirement.** Plain `connect` needs an interactive terminal, and `--web` is the one mode that does not. For scripted work, the intended commands are `ant beta:sessions:events stream` and `ant beta:sessions:events send`.